A market-research dashboard needs a progress panel listing the stages of a large agent job, and its developer has been hard-coding stage labels. In Claude Managed Agents (beta), such a job can be a dynamic workflow run, where the agent writes a plan made of phases. The `workflow_run.created` event carries the names and descriptions of the run and of its phases, so the panel can take its labels from that event.

In the Python SDK, the event arrives on the session's stream:

```python
with client.beta.sessions.events.stream(session.id) as stream:
    for event in stream:
        if event.type == "workflow_run.created":
            print(event.workflow_run_id, event)
```

Names in `workflow_run.created` are cut to 64 characters. A phase that the agent gave a longer name will appear shortened in the panel.